A 63-character label is the limit that a sandbox session's handle name has to fit, and twelve of those characters are hex digits of `sha256(session id)`. The rest comes from the session id in lowercase, with non-alphanumeric runs turned into `-` and shortened to leave that room. The handle is the Kubernetes Agent Sandbox object that stands for one CMA session: a SandboxClaim under `-claim-mode` `sandbox_claim`, or the Sandbox under `direct`. This naming rule belongs to `cma-dispatcher`, the work queue dispatcher in anthropics/anthropic-cli.